The Shippo connector for Claude handles several everyday shipping tasks through Shippo's multi-carrier shipping software. It compares real-time rates across carriers such as USPS, UPS, FedEx, and DHL. It creates shipments and can either buy or refund labels. The connector also validates and standardizes addresses, and it tracks packages. According to the Claude marketplace listing, all of these actions run against the user's Shippo account.